"(no prior baseline)" is the text an owner sees when a figure has no earlier period to be compared with; the field is kept rather than dropped. In every other case the number appears next to its change from the prior period, and even a point-in-time figure such as cash balance is shown with its week-over-week movement. The rule rests on the view that an uncompared number is a missed insight, and it comes from Anthropic's business-pulse skill in the small-business plugin.